A ski resort's developer is planning two scripts. One sends uploaded slope reports to Claude and gets back a morning snow bulletin. The other pulls figures on how much the resort's organization has been using Claude. She hoped a single secret would cover both.

Claude Platform splits this work between two kinds of API key, each named for its main job. The bulletin script calls Claude, so it needs a Developer API key, which works with APIs such as Messages, Files, and Managed Agents. The usage script reports on the organization, and that belongs to an Admin API key, which works with APIs such as the Admin API and the Compliance API.

Reusing the Admin API key for the bulletin would fail, since that kind of key can't call Claude. If she goes with keys, she needs one of each.